Several volunteers typed up test cases for a bird-identification Q&A app that runs on the Claude API. The maintainer has noticed one entry cut off mid-sentence and another that appears twice, and he wants to know how widespread the mess is without scrolling through everything.

Tier 1 of an eval case-set audit handles this: a short script that loads every case and reports on the full set. Claude Platform's eval guidance lists what it should print:

- exact- and near-duplicate rate
- label or category balance
- prompt-length and expected-answer-length distributions
- schema validity and missing-field counts
- obviously malformed rows

The script is cheap and exhaustive. It catches skew, duplicates, truncation and broken rows regardless of how large the set is. His repeated entry would show up in the duplicate rate, and the remaining reports cover truncated and malformed rows. A close read of sampled cases follows as tier 2.